**Q: Can an automated Claude Code job touch things outside my repo? I'd love something that sorts through support requests without me.**

Yes. A Claude Code cloud scheduled task (formerly a routine, in research preview) can use your connected MCP connectors during each run. Connectors are the claude.ai integrations on your account, and they let Claude both read from and write to external services.

Support triage is a good fit: the task might read requests from a Slack channel and create issues in Linear. MCP servers that you added locally with `claude mcp add` are different, because they are stored on your machine and don't show up in the connectors list. Connectors are managed at claude.ai/customize/connectors.